Two requests have landed on the desk of a software architect at a ticketing company. Marketing wants a chat helper for fans buying seats, and operations wants an internal tool for asking how sales are going. She worries that this means designing two unrelated systems.

Anthropic's open blueprint for commerce agents on Claude is built to avoid that split. Customer-facing agents and internal agents in the blueprint use the same architecture, the same tools, and the same setup, along with a presentation layer that Anthropic calls intuitive. The choice of skills, the listed capabilities of each agent, is left to the team: it picks the ones it needs, tuned to its industry. For the fan helper she might pick catalog search and discovery plus cart actions and checkout. For the internal tool she might pick sales analytics and insights. Entertainment is one of the four industry implementations in the repository.